Over a year, a podcast editing assistant picked up a new capability with nearly every release: trimming, three kinds of noise cleanup, chapter markers, artwork upload, billing lookups, listener statistics. All of them go into each request, and the team now sees overlapping functions chosen in place of the intended one.

Each capability is a tool definition sent to the Claude API, and the number of definitions is worth limiting. Too many tools can confuse the model, so the set should stay focused.

The team can apply this by asking what the editing conversation actually needs. Billing and statistics tools can be left out of editing requests. The three cleanup tools could merge into one, with an `enum` parameter listing the fixed set of cleanup types. The tools that remain should have specific names and detailed descriptions, since Claude relies heavily on descriptions to understand when and how to use tools.